**Newest vaults come first**

Someone looking for the newest vault on a page of Claude API results should check the start of the list, since older vaults follow behind newer ones. This newest-first order applies to the `data` array, the response field that holds the page's `BetaManagedAgentsVault` objects. The operation that returns it is List Vaults, a beta endpoint called with `GET /v1/vaults`.